**Q: Could I send several tool results for one long call, a few interim ones and then the final?**

No. A custom tool call in Claude Managed Agents (beta) has only one result, so a running custom tool can't send progress through it. In a session with async tools, give the agent an update by sending a message, such as "The export has written 3 of 8 files." You don't have to wait for the session to go idle to send it. Keep in mind who reads it: the message goes to the primary thread, even if a subagent made the call. Save the single result for when the call finishes or when you end it.